# Feasibility study: driving a browser from the code execution sandbox

A price-comparison project on the Claude Messages API proposed that Claude write a script in the code execution sandbox and have that script call browser actions in a loop. The design depends on **programmatic tool calling**, where tools are called from within the sandbox.

**The sandbox side supports it.** `code_execution_20260120` adds programmatic tool calling, and `code_execution_20260521` discloses the per-cell time limit in its tool description. These versions are capability-keyed, so old and new are both current. `code_execution_20250825` brings Bash and file operations, and the legacy `code_execution_20250522` handles only Python.

**The browser side does not.** `browser_toolset_20260801` is a client toolset, a single entry for a fixed set of member tools. Its optional fields are `configs`, `cache_control` and `allowed_callers`, and the last accepts one value:

```json
{
  "type": "browser_toolset_20260801",
  "allowed_callers": ["direct"]
}
```

A code execution caller in that list returns an `invalid_request_error`. The computer use toolset has the same restriction.

**Alternatives.** Browser use can stay with direct calls. It is a client tool, like memory, bash, text editor, computer use and wait, so the application executes it. Web fetch is a server tool, like web search, code execution, advisor, tool search and the MCP connector, so Anthropic runs it. If fetching is enough, four capability-keyed versions are all current:

- `web_fetch_20250910`
- `web_fetch_20260209`, which adds dynamic content filtering
- `web_fetch_20260309`, which adds a cache-bypass option
- `web_fetch_20260318`, which adds response-inclusion control